A backend engineer at a small online retailer keeps her product embeddings in Zilliz Cloud. She already works with Claude during the day, and she wonders whether there is a ready-made add-on that would help her look after that hosted service from there.

The Claude plugin marketplace on claude.com has a listing that matches her question. The plugin is called Zilliz, and its listing describes it as a "Zilliz Cloud management plugin". The maker is given as Zilliz, so the name on the plugin and the name of its author are the same.

To check it before adopting it, she can open https://claude.com/marketplace/plugins/zilliz. The page carries the description, an install option, and a "View source" link to the plugin's source.